Marta administers laptops for a logistics firm whose engineers connect Claude Desktop to Linux build servers over SSH, with Amazon Bedrock as the provider. An engineer asks her how much leaves the server when he only browses his old terminal conversations and picks nothing.

The feature he is using is `/resume`, typed in the message box of a new Code session on the SSH host. It needs Claude Desktop 6.28899.6 or later and a Linux or macOS host. To build the list, Claude Desktop fetches the first 64 KiB and the last 64 KiB of every session file that passes its Amazon Bedrock check, which leaves out sessions holding another provider's reply or ever opened under a Claude sign-in. For the folder's other session files, the device receives four things only: the name, the project folder's name, the size, and the time.